A head of sales at a mid-sized software company is wary of being the first to try a beta product. When her team proposes connecting Claude to their deal records, she asks who else has already put it in front of sellers.

Anthropic's announcement of Salesforce in Claude, the plugin it built with Salesforce, names three Anthropic customers that had deployed it to their organizations: GitLab, Siemens, and Legora. The announcement also says that 14,000 Salesforce sellers were using it in their work. Both the names and the figure are Anthropic's own account, given when it released the plugin in beta. For her purposes, they show two kinds of use at that point: deployments at GitLab, Siemens, and Legora, and day-to-day use by those 14,000 Salesforce sellers.